Information about a presentation workspace, its teamspaces, folders and members can be requested from Claude through tools named for each: `get-workspace-info` for the workspace, `get-teamspace` and `list-teamspaces` for teamspaces, `list-folders` for folders and `list-workspace-members` for members. The same Claude marketplace tool list also contains `get-job` and `list-pitch-skills`. The plugin that provides all seven is Pitch.